**Where Claude Code telemetry goes after a gateway `/login`**

A locally set `OTEL_EXPORTER_OTLP_ENDPOINT` stops receiving data once a Claude Code session is signed in to a Claude apps gateway with `/login`, because the CLI directs its OTLP/HTTP exports to the gateway instead. The exception is a policy that names your collector as the endpoint. Exports can also vanish at the gateway: a signal lacking a destination is accepted and then dropped. The destinations that do receive relayed exports are those configured in `telemetry.forward_to`.